**Model IDs and rates for the two November 2026 models? Also, what would 2 million tokens in and half a million out cost?**

The IDs are `claude-fable-5-2` (Claude Fable 5.2) and `claude-mythos-5-2` (Claude Mythos 5.2). Both launched on November 9, 2026, built for demanding reasoning and long-horizon agentic work, and they shared one price: $8 USD per MTok (million tokens) of input and $40 USD per MTok of output.

At those rates, your workload comes to $16 for input plus $20 for output, or $36 on either model. Fast mode was billed separately at premium pricing.

Access differed between the two. Claude Mythos 5.2 was available only to organizations verified through Anthropic's verification programs, such as the Cyber Verification Program.